A car-dealership group keeps an activity feed of changes to its Claude Managed Agents setup. One afternoon an admin makes a single deletion, and the feed fills with six entries that look like someone else's doing.

Certain webhooks are side effects of a change to a different resource:

- Deleting a vault, the container for credentials, fires `vault.deleted` and one `vault_credential.deleted` per credential it held. A vault with five credentials explains six entries.
- Archiving a vault leads to `vault_credential.archived`.
- Archiving or deleting an agent leads to `deployment.archived` for the scheduled deployment.

Each of those dependent events also fires when the credential or deployment is changed directly, so the event type alone does not reveal the cause. Events can arrive in any order, which means the feed should not expect the parent's event first. Deleted vaults and credentials can no longer be fetched.